**Building a dashboard of Claude consumption. Which reporting API do I point it at on Google Cloud?**

*Anthropic managed offering. I've seen two APIs with nearly the same name.*

Claude Models on Google Cloud (Anthropic managed) supports both, to different degrees. The Usage and Cost Analytics API (beta) is available. The legacy Usage and Cost API is available only in part: its usage endpoint is supported, and nothing else from it is.

Two setup details apply to either choice. First, send the usage and cost calls to the base URL without the workspace. Second, check the IAM role of the identity behind the dashboard: of the three predefined roles, only `roles/claude.admin` allows usage and cost calls.